**The restored database is swapped in on our self-hosted Claude Managed Agents install. Can I bring the whole stack up now?**

Not yet. Start the server of the old release, meaning the release that the backup came from, and leave its sandboxes stopped. That order lets you correct the restored records first, for example by archiving an agent again or revoking keys again. It also matters for files: starting the sandboxes permanently deletes the `/workspace` files of sessions created since the backup, so copy what you need before that step.

Check the old release's version too. A release earlier than 0.16.0 has earlier service and command names, and you use those names from the server start onward.